**Having a cited draft start without manual effort**

Research requests that arrive in an intake folder can be turned into first-draft memos automatically. A user who has saved a `/research-memo` skill in Claude Cowork might write: "Set up a scheduled task for weekdays at 9am: check Research/Intake for new requests and run /research-memo on each one, saving the memo to a subfolder named for the question." The feature behind this is the scheduled task, which can also be reached by opening **Scheduled** in the sidebar.